The Claude for nonprofits discount, which gives eligible organizations nonprofit pricing on the Claude Team and Enterprise plans, remains active as long as the organization maintains its nonprofit status. Its duration is therefore tied to that status, which Anthropic's partner Goodstack verifies when the organization applies.